Seeing the same object ID twice in a federation rule that the Claude Console wizard built for an Azure managed identity is normal. One copy is the exact `claims.oid` match, and the other, equivalent to it, tests the subject of the Microsoft Entra token. Keep all 36 characters of the second copy when you edit the rule. Trimming it to part of the GUID or replacing it with a wildcard grants Claude API access through Workload Identity Federation to each service principal and managed identity in the tenant. The field holding that second copy is `subject_prefix`.